A contractor has added a helper that reads thinking and effort settings from environment variables to Sierra's benchmark. Now he must connect it, and his editor has filled with type warnings.

In the eval-audit-and-sweep skill's tau2-bench patch (Picking the Right Model workshop, anthropics/cwc-workshops), that helper is `_sweep_extra_kwargs()`. Every `generate(...)` call in `src/tau2/agent/llm_agent.py` is changed to pass:

```python
**{**self.llm_args, **_sweep_extra_kwargs()}
```

Three agent classes, `LLMAgent`, `LLMGTAgent` and `LLMSoloAgent`, each spread `**self.llm_args,` into their own `generate(` call, so all three need the change. The easiest route is a `replace_all` on `**self.llm_args,\n        )`. The user-simulator and judge paths stay untouched because they live in different modules.

The warnings are about 15 pre-existing Pyright diagnostics (list-invariance of `APICompatibleMessage` versus `Message`, Optional `actions` attribute access) that trigger once the file is touched. The skill says that they are unrelated to the patch and can be ignored.